**Q: I saved a custom output style file and named it in my settings. What else does the Claude Agent SDK need in order to load it?**

It needs a setting source. Output styles, the markdown files that change Claude's role, tone, and output format, are loaded by the Claude Agent SDK when the options include the user or project source:

- TypeScript: `settingSources: ['user']` or `settingSources: ['project']`
- Python: `setting_sources=["user"]` or `setting_sources=["project"]`

For reference, user-level styles are saved in `~/.claude/output-styles/`, and project-level styles in the repository's `.claude/output-styles/`. Selecting the style is a separate step: set `outputStyle` through the `settings` option in either language.